Claude's helpfulness as an assistant was a goal of its training. One method used toward that goal relies on people ranking example texts, after which the model is encouraged to prefer outputs like those ranked higher. Readers who want more detail can turn to a paper from Anthropic at https://arxiv.org/abs/2204.05862. Its subject, and the name of the method, is RLHF (reinforcement learning from human feedback).